**I'm new to administering our company's Claude account. Who is allowed to set up the feature that checks prompts against our security server, and where would they find it?**

The feature is called inference hooks, and in a Claude Enterprise organization it is configured by Owners and Primary Owners. The settings are on the Inference hooks admin page, which sits under Data and privacy. That page has a switch labeled "Enforce verdicts". A verdict here is the allow or deny answer returned by the AI security server, which your organization or its security vendor runs. Inference hooks send each governed prompt to that server and wait for its answer before inference starts.